`shared/replies.md` is the rules file shared by every skill in Claude for Manufacturing, a plugin in the GitHub repository anthropics/claude-plugins-official. The plugin is a reference implementation that is not actively maintained. One of the file's rules covers plant memory: the plant profile and the plant's rates are written once, by the `onboarding` skill. After that, each later run finds them with no folder, no project and nothing to upload.